**What a given block of reasoning was looking at**

When Claude Opus 5.6 writes a thinking block on the fourth turn of a conversation, its reasoning concerns a specific body of content: the system prompt in `system`, the definitions in `tools`, and all messages before that point. Messages added later aren't part of it. Claude Platform calls this preceding content the block's prefix. Models with preserved thinking run a comparison on it whenever the block comes back in a request, and that comparison is the prefix check.